Storing a sign-in credential for an MCP directory listing is logged in the Claude Compliance API feed (`GET /v1/compliance/activities`) as `credential_set`, replacing one as `credential_rotated`, and removing one as `credential_cleared`. If the earlier stored state is unknown, these labels can be inexact. A client ID that was already present can show as `credential_set`, a first-time credential can show as `credential_rotated`, and removing something that wasn't there can show as `credential_cleared`. All three are values of `action` on `mcp_directory_server_updated`.